**Q: What does CData Connect AI say sets it apart from other managed MCP platforms?**

Its listing in the Claude marketplace points to semantic intelligence. The claim, in the listing's own words, is that Connect AI is "the only managed MCP platform built with semantic intelligence that understands your data's metadata and relationships across systems for multi-source analysis." MCP here is the Model Context Protocol. The listing describes this semantic intelligence as understanding two things: the metadata of a customer's data, and the relationships that run across different systems. The stated purpose is multi-source analysis, meaning analysis that draws on more than one data source. The word "only" is the listing's own claim about the product.